Claude Opus 4.8 performs well on existing Claude Opus 4.7 prompts without changes, and its particular strengths are long-horizon agentic work, knowledge work, vision and memory tasks. The effort parameter, which tunes intelligence versus token spend, is likely to be more important for this model than for any prior Opus. Developers should experiment with effort actively when they upgrade.